The maintenance planner at a bottling line offers his own username and password so that Claude can read work orders, since his account already sees everything.

Step 6 of the custom-connector skill, part of the Claude for Manufacturing plugin, rules that offer out on several counts. A connector gets the narrowest scope that does the job. It is read-only unless a write is genuinely required and has been approved. It authenticates with tokens and OAuth only, never with a password. It also runs under a dedicated integration user, meaning an account that exists for the connection, and never under someone's personal login.

The skill gives a practical reason for the dedicated user: access can be revoked without locking a person out. If the plant later shuts off the connector, the planner can still sign in to his own account.